**I'm brand new to `edgartools`. If all I have is a stock ticker, how do I get to that company's newest annual report?**

Create a `Company` from the ticker, list its filings of the form you want, and take the latest. A CIK, the SEC's company identifier, works in place of the ticker.

```python
from edgar import Company

company = Company("NVDA")
company.name, company.cik, company.industry

filings = company.get_filings(form="10-K")
latest_10k = filings.latest()

latest_10k.form, latest_10k.filing_date, latest_10k.accession_no
```

As the `edgartools-sec-data` skill in Anthropic's Research Desk workshop shows, the company object exposes `name`, `cik` and `industry`. `get_filings` also accepts other forms, including "10-Q", "8-K" and "DEF 14A". Calling `.latest()` returns the most recent filing of that form, and each filing carries `form`, `filing_date` and `accession_no`.